**Which skill names are accepted**

Of four ways to name a folder, only one passes:

```
notion-project-setup   ✅
Notion Project Setup   ❌ spaces
notion_project_setup   ❌ underscores
NotionProjectSetup     ❌ capitals
```

The accepted form is kebab-case. Case matters for the main file inside the folder as well, where spellings like `skill.md` or `SKILL.MD` fail and only `SKILL.md` is valid. Both requirements appear among the critical rules in Anthropic's guide to building skills for Claude.